Clicks from Mei's help-desk agent land up and to the left of their targets. Her display is twice the size of the screenshots she sends, and she forwards positions unchanged.

With the beta computer toolset (`computer_toolset_20260801`) in the Anthropic TypeScript SDK, each coordinate sent to a driver is in pixels of the full screenshot. It is never in display pixels or in pixels of a `zoom` image. Her `BetaAbstractComputerToolset20260801` subclass must scale incoming coordinates to display pixels, convert `cursor_position` results back to screenshot pixels, and hold the capture size fixed for the session.

The arrays in `input` are shared with the message history, so scaling in place would alter the conversation. Her own helper builds a new array instead:

```ts
function toDisplay(coordinate: number[], scale: number): number[] {
  return coordinate.map((value) => Math.round(value * scale));
}
```

With a scale of 2, `[640, 360]` becomes `[1280, 720]`.